**Editing a request before resuming a turn**

A developer who adjusts parameters between a turn's first request and the request that continues it cannot change them freely. The resumption token permits some differences and not others, and even a change in key order can count as a difference. A disallowed edit is rejected with a 400 error whose code is `resumption_request_changed`; once the edit is corrected, the original token goes out again. These limits on changeable fields are the request rules of Resumable Messages, in beta on the Claude API (`resumption-2026-10-08`).